The `amount` inside `max_list_cost` counts US cents, not dollars. In a Claude Managed Agents (beta) session budget, it must be a whole number written as a string: `"125"` sets a $1.25 cap, and `"500"` sets a $5 cap. A developer who writes `"5"` hoping for five dollars has asked for five cents. The API accepts a string instead of a numeric value so that floating-point rounding is never applied to the figure.